**Starting fresh with MCP tunnels: which header and credentials do I need?**

I'm new to all this and have no existing code. I keep seeing two different beta header dates and two different scopes mentioned, and I can't tell which pair applies to me.

**Answer:** A new MCP tunnel integration should call `/v1/tunnels` on the Claude API. Send this beta header:

```
anthropic-beta: mcp-tunnels-2026-06-22
```

Authenticate with a WIF token carrying the `workspace:manage_tunnels` scope. The other pair you have seen, `mcp-tunnels-2026-05-19` with `org:manage_tunnels`, goes with the deprecated Admin API Get Tunnel Certificate endpoint under `/v1/organizations/tunnels`. That older pair serves existing integrations during a migration window, after which the endpoint will be removed.